**Q: We've just put together a new report template. When does the client-report skill in anthropics/financial-services say compliance should look at it?**

Before it first goes out. Among its important notes, Anthropic's client-report skill, part of the meeting-prep-agent plugin, says: "Review for compliance approval before first distribution of a new template". The condition concerns a new template, and the timing is ahead of its first distribution. More broadly, the repository's README says that every output of its agents is staged for human sign-off, and that users are responsible for verifying outputs and for compliance with the laws and regulations that apply to their firm.